The morning health report for a regional weather-bulletin writer ends in a Python traceback. It joins the model names on every row of Claude limits into one string, and the last row has no names to join.

The Rate Limits API fills `models` only for `model_group` entries. Other groups, such as the `batch` group for the Message Batches API, return `null`. A conditional expression handles both cases:

```python
import anthropic

client = anthropic.Anthropic()

for entry in client.organization.rate_limits.list():
    models = f" ({', '.join(entry.models)})" if entry.models else ""
    print(f"{entry.group.type}{models}")
```

When models are listed, the line reads like `model_group (claude-opus-5-5, claude-opus-5-6)`. When they are not, the suffix is an empty string and the line is just `batch`. The same expression works on results from `client.organization.workspaces.rate_limits.list(...)`. Both calls need Admin API credentials.